**Q: How can my Claude API agent keep context from one session to the next, and where does that data get stored?**

The Anthropic-provided memory tool is designed for saving context across sessions. Claude works with a directory named `/memories`, writing to it and reading from it.

Where the data physically lives is up to you. Memory is a client-side tool: Anthropic defines its name, schema and usage pattern, but your application executes the calls, and you implement the storage backend behind `/memories`. Plan on writing that layer, because the tool doesn't run on Anthropic infrastructure the way server-side tools such as web search do. When Claude reads or writes in `/memories`, your backend serves the operation.